**Letting a startup script write the opening request**

Every night, a build engineer's pipeline runs Claude Code unattended. Priyanka currently has a wrapper script assemble the opening instruction, and she would rather the project's own configuration supply it.

The fit is the `initialUserMessage` field of a SessionStart hook, which Claude Code runs when a session starts or resumes. The field is a string that becomes the first user message. It works in non-interactive mode with the `-p` flag, and in Agent SDK, VS Code extension, and cloud sessions.

```json
{
  "hookSpecificOutput": {
    "hookEventName": "SessionStart",
    "initialUserMessage": "Summarize last night's failing tests."
  }
}
```

Passing a prompt as well does not replace the hook's message. The hook's text goes first, and Priyanka's prompt follows as the next turn. If the hook ships in a plugin, that plugin has to be installed before the session starts, or the field is ignored.